**Q: I thought every elementary answer space from the `k12-lesson-plan-creation` skill had handwriting lines. Is that true for my grade 3 math worksheet too?**

Math is the exception. In the skill's `lesson.json` (anthropics/k12-teacher-skills), `answer_box` blocks, which give students writing space after a task, draw ruled handwriting lines for K-5 except in math, where the default is open space.

The `ruled` field sets the surface explicitly. With `ruled: true`, the box draws lines at any grade, which is the surface meant for answers of composed sentences. With `ruled: false`, it gives open space for drawing or model-sketching. A lined box for a written math explanation looks like this:

```json
{"type": "answer_box", "ruled": true}
```